**Do I have to sign up with Supraise before I can do anything with its Claude shopping plugin?**

No, searching is open to you without an account. With the Shopping by Supraise plugin, you can ask Claude for a product or a gift idea and look through the results before registering. A Supraise account becomes necessary for four things: carts, checkouts, orders and gift plans. In practice, you could compare prices on a pair of headphones with no sign-up at all, but you would need the account to put them in a cart, go to checkout, track the order or set up a gift plan.